**Limiting a category to four choices**

Dispatchers at a property firm send out four kinds of workers, and Diego's routing code has one branch for each. He needs Claude Opus 5 to pick a category from that set when it reads a tenant's complaint.

Structured outputs in the Claude API handles this through the JSON schema sent in `output_config`. An `enum` list on a string field gives the values that Claude can choose from. Inside the schema's `properties`, the field looks like this in Python:

```python
"trade": {
    "type": "string",
    "enum": ["plumbing", "electrical", "heating", "other"],
},
```

Claude might still change a value's capitalization, so "Plumbing" could arrive where the list says "plumbing". Diego's app should ignore capitalization when it reads the value. Lowercasing the parsed field before comparing does the job:

```python
trade = ticket["trade"].lower()
```

Here `ticket` is the dictionary parsed from Claude's finished JSON reply.